**Q: What does `claude --cloud` actually do? I've seen it used with a task and with an ID.**

The Claude Code CLI's `--cloud` flag does two different things, depending on what you pass. Given a task description, it creates a new cloud session on claude.ai for your current repository:

```bash
claude --cloud "Fix the authentication bug in src/auth/login.ts"
```

Combined with `-p` and a session ID or a claude.ai/code URL, it starts nothing new. It queues a message into that existing session:

```bash
claude -p "your message" --cloud <session-id>
```

The flag requires a claude.ai account, and it's unavailable when Claude Code is configured for Amazon Bedrock, Google Cloud's Agent Platform, or another third-party provider.